# Seeing which instructions file loaded and why (TypeScript Agent SDK)

Recording which instructions file was loaded, its kind and the reason takes three always-present fields in the TypeScript Agent SDK. The path is `file_path`. The kind, `memory_type`, uses capitalized values: `"User"`, `"Project"`, `"Local"`, `"Managed"`. The reason, `load_reason`, uses lowercase ones: `"session_start"`, `"nested_traversal"`, `"path_glob_match"`, `"include"`, `"compact"`. `globs` (`string[]`), `trigger_file_path` and `parent_file_path` might be undefined. All of this belongs to the `"InstructionsLoaded"` event and its type, `InstructionsLoadedHookInput`.

```typescript
function logLoad(input: InstructionsLoadedHookInput) {
  console.log(input.file_path, input.memory_type, input.load_reason);
}
```